Helen, a finance analyst at a logistics company, is drafting next quarter's software budget. The operations lead mentions that the company may restrict Claude's processing to servers in the United States, and Helen needs to know whether that changes the line item.

It does. The company is on a usage-based Claude Enterprise plan, and the option under discussion is US-only inference, a setting that runs inference (the model's processing of requests) on US servers across every Claude app. While it is on, usage on Claude Opus 4.6, Claude Sonnet 4.6, and later models is billed at 1.1x standard API rates. To model the change, Helen multiplies the projected standard-rate cost for those models by 1.1: usage that would cost $1,000 at standard API rates comes to $1,100. The multiplier holds while the setting is on, and the setting is off by default.